A project manager at an agency starts each engagement by recording who does what, and the headcount changes from one project to the next. She wants a Claude Code command that copes with two people as well as six.

The "Iterative Collection" pattern (Pattern 4) fits. It is described in the interactive-commands reference of the plugin-dev plugin's command-development skill in anthropics/claude-plugins-official. The command first uses AskUserQuestion, the tool for prompting with options, to ask "How many team members should we set up?", offering 2, 3, 4 or 6 people. It then calls the tool again for each member, from 1 to N based on that answer:

```markdown
Question: "What role for team member [number]?"
Header: "Role"
```

Each member's information is stored. After all N members are collected, the command creates one team configuration file with all members and their roles.